The following Windows PowerShell pipeline splits PATH, the list of folders searched for programs, into separate entries and filters them for the Claude Code install folder:

```powershell
$env:PATH -split ';' | Select-String '\.local\\bin'
```

When it prints `C:\Users\you\.local\bin`, with your own user name in place of `you`, the folder is already in PATH, and the next step is to look for conflicting Claude Code installations. When it prints nothing, the folder is missing and must be added to your User PATH.